**Q: Only a handful of turns in my Claude Fable 5.1 sessions have long gaps, maybe 1 in 20. Surely the 1-hour prompt cache isn't worth it yet?**

It may already be. In Anthropic's cache duration measurement on Claude Fable 5.1, a 20-issue triage job run in August 2026, the 5-minute and 1-hour settings broke even at 3.1% of turns paused. One turn in 20 is 5%, which is past that point.

The measured sessions sit on either side of it. With no pauses, the 5-minute cache cost $2.42 USD per session against $3.09 for the 1-hour cache. With 10% of turns paused 6 minutes, the order flipped: $4.50 against $2.96. The 3.1% figure comes from that one job and model, so count the gaps between your own requests before choosing.